**Q: Agent SDK workshop: do I need a new module or some registration call to create a sub-agent?**

Neither. In Anthropic's Agent SDK workshop (anthropics/agent-sdk-workshop, Python), the entire shared sub-agent library is one dictionary named `SUBAGENT_CATALOG`, found in `02-breakouts/_shared/subagent_library.py`. Each key is a sub-agent's name, and each value is an `AgentDefinition`, the object that describes that sub-agent. Creating a new one means adding one more key and value:

```python
SUBAGENT_CATALOG: dict[str, AgentDefinition] = {
    ...
    "translator": AgentDefinition(...),
}
```

Here the `...` marks stand for the existing entries and for the definition's fields. The key, `"translator"` in this case, is the name you later put in a breakout's `SUBAGENTS` list to turn the sub-agent on.